**OpenTelemetry tracing in the Claude Agent SDK**

OpenTelemetry (OTel) support is native to the Claude Agent SDK, which shares the Claude Code runtime and exports metrics and events when telemetry is enabled. That lets it plug into an existing stack such as Grafana, Datadog, Honeycomb or Langfuse. Enabling it is optional, and the agent runs identically either way. Separately, every `ResultMessage` carries per-turn cost and token usage in `.total_cost_usd` and `.usage` without additional wiring.

```bash
export CLAUDE_CODE_ENABLE_TELEMETRY=1
export OTEL_METRICS_EXPORTER=otlp
export OTEL_LOGS_EXPORTER=otlp
export OTEL_EXPORTER_OTLP_PROTOCOL=grpc
export OTEL_EXPORTER_OTLP_ENDPOINT=http://your-collector:4317
```